Every Friday, Tomás, the only editor of a neighborhood food bulletin on beehiiv, copies last week's issue, swaps in new text and adjusts the reusable layout. He wants to know whether Claude has any means of copying and revising that material in his account.

The beehiiv connector, listed in the Claude marketplace on claude.com, connects a beehiiv workspace to Claude and includes tools (named actions available to Claude) for posts, post templates and pages:

- Posts: `duplicate_post`, `edit_post`, `edit_post_content`
- Templates: `duplicate_post_template`, `edit_post_template`, `edit_post_template_content`
- Pages: `edit_page`

Posts and templates each have a matching set of three, with one tool for duplicating, one for editing, and a separate one whose name ends in `_content`. By name, `duplicate_post` and `edit_post_content` fit his weekly copy and rewrite, while the template tools fit his layout changes. Installation starts from the listing's "Add to Claude" button.